"Why did it recommend the wrong brake pads?" asks the product manager at a bicycle-parts shop, who doesn't write code. Until now, answering such questions meant that an engineer dumped a session's events to a file and pasted fragments into team chat.

For Claude Managed Agents (beta), the Console has a session viewer that makes the script unnecessary. A session is one run of an agent, and the viewer lets anyone with the Console open inspect it without code. It shows the transcript, per-tool stats, cost and threads.

Pointing a colleague at the exact moment is supported as well. The viewer accepts a deep link to a single event through a query parameter:

```
?event={event_id}
```

An engineer who finds the event where the wrong part was chosen can fill in its ID and send the product manager a link to that event.